On Claude Enterprise plans, the organization setting **Start new tasks in "Automatically approve" mode** applies now to the Claude Cowork side panel in Chrome, where new tasks already begin in "Automatically approve." Outside that side panel, new Enterprise tasks still begin in "Manually approve." The setting, found in **Organization settings > Capabilities**, controls whether new chats and tasks can start in the "Automatically approve" mode.